**Which 9:00 does a cron expression mean?**

Typing the expression below into a Claude Code cloud scheduled task produces weekday runs at 9:00 AM UTC, because five bare fields are always read as UTC:

```text
0 9 * * 1-5
```

Look at the start of the field before entering hours. It may already carry a zone marker, in which case leaving the marker means the hours follow that zone, while removing it puts you back on UTC. The marker is the `CRON_TZ=` prefix. Cloud scheduled tasks, once called routines, are a research preview feature.